**I assumed the Vasara plugin for Claude only covers Lithuanian domestic law. Is that right?**

That's mistaken, because Vasara reaches into European law too. On the legislative side, the plugin searches Lithuanian national legislation along with EU regulations and directives. For case law, it draws on five courts: the Constitutional Court, the Supreme Court, the Supreme Administrative Court, the CJEU (Court of Justice of the European Union) and the ECtHR (European Court of Human Rights). A lawyer researching a Lithuanian question with an EU dimension can therefore use the same plugin to look at a national statute, an EU directive and a CJEU ruling.